When a live transaction begins, in-house M&A counsel using Anthropic's corporate-legal plugin need to add details about that deal without redoing their house setup. The plugin handles this with a shorter interview that covers only context particular to the deal and keeps drawing the house approach from the existing plugin config. This per-deal setup is limited to the M&A module. It is started with `/corporate-legal:cold-start-interview --new-deal`, an option of the cold-start-interview skill in the claude-for-legal GitHub repository.